Claude's closing answer gets printed in Anthropic's sample Go tool loop even though the loop breaks on that very response, and so does any text in a response that stops with `pause_turn`. The reason is that displaying text and executing tools are separate passes. Display happens unconditionally, before any `continue` or `break`. Execution waits until `resp.StopReason` equals `anthropic.StopReasonToolUse`. The earlier pass looks for `anthropic.TextBlock`, the later one for `anthropic.ToolUseBlock`, and both range over the same slice, `resp.Content`.

```go
// runs on every response, before the stop-reason checks
for _, block := range resp.Content {
    if text, ok := block.AsAny().(anthropic.TextBlock); ok {
        fmt.Println(text.Text)
    }
}
```